IncuVersity is a new program from The DO that aims to help 20,000 early-career entrepreneurs build businesses with Claude over the coming years. Anthropic announced that it is a founding partner of the program. In the same announcement, made with the fall release of Claude for Small Business, Anthropic said it is partnering with Echoing Green, which backs early-stage social entrepreneurs around the world, as Echoing Green incorporates Claude into its new AI-focused programming.